A migration at a publishing house will take many months. The technical lead fears an AI tool that forgets earlier decisions, cannot carry out large changes itself, and cannot reach the other software the team uses.

Anthropic's Code Modernization Playbook says effective agentic coding solutions comprise three essential technical components, and they line up with his fears. Memory systems maintain context across long-running projects. Function capabilities execute complex transformations. The third component is the ability to connect to many tools through open standards like the Model Context Protocol (MCP). According to the playbook, which lists them as advanced features, these components work together to ensure successful modernization outcomes. He can look for all three in each candidate tool rather than judging any one of them alone.